The write-spec skill, in Anthropic's product-management plugin, asks for 3-5 non-goals in a product requirements document (PRD). A non-goal is something the feature explicitly will not do, including adjacent capabilities left out of the current version. Each gets a brief reason, such as not enough impact, too complex, a separate initiative or premature. The skill says non-goals prevent scope creep during implementation and set expectations with stakeholders.